**Q: I just installed Anthropic's Claude for Healthcare plugin and saw something called doc-extract in it. What is it for, and which file types can it read?**

The doc-extract skill, part of the Claude for Healthcare plugin in the anthropics/healthcare GitHub repository, turns a document file into plain text. It handles PDF, DOCX, XLSX, PPTX and RTF files, as well as plain text, markdown and HTML. The skill is meant for cases where a binary document needs to become text. Its own description gives two examples: a contract PDF and an EHR DocumentReference attachment, meaning a document attached to an electronic health record. Like everything in the plugin, doc-extract is experimental, provided as-is for evaluation against test or sandbox systems, and not validated for clinical use.